**Decision Guide: Choosing and Storing a Science Exit Ticket**

This guide follows the science rules of the `k12-lesson-plan-creation` skill in Anthropic's anthropics/k12-teacher-skills repository. It covers which kind of exit ticket (the single item that closes a lesson) suits a class, and where each part of it is stored.

**Which grade is the lesson for?**

- If the class is in grades K–2, use a drawing or an oral prompt.
- If the class is in grades 3–5, present a new small phenomenon and have students explain it using what they figured out that day. The phenomenon they investigated during the lesson does not qualify.
- If the class is in grades 6–12, send students back to their opening quick-write to self-assess what evidence changed their thinking.

**Where does the prompt go?** It belongs in the `student` field of `shared.exit_ticket` in `lesson.json`, the file that holds the lesson's content. A note for the teacher about collecting responses can go in the `teacher` field, which is optional, as the `?` indicates:

```
shared.exit_ticket: {student: <prompt>, teacher?: <collection note>}
```

**How are responses sorted?** There are three buckets: "Got it", "Almost there" and "Needs re-teaching".

**Where do the sort criteria go?** They are written as a separate `cards` block, which is placed in the lesson plan after the exit ticket has been pulled in. The skill points to `example_lesson.json` for a model of that placement.